An energy company's internal tools team wants a map with Slack channels as rows and Claude's granted connectors and repositories as columns. They already have lists of workspaces and channels, but nothing links those to access.

The Claude Tag API (beta, Claude Enterprise organizations only) supplies the link through Bundles, which are named sets of access, and their targets, which are attachments to channels and workspaces. The team calls List Bundles, then lists each Bundle's targets, reading every page. In Python, the targets call looks like this:

```python
client = anthropic.Anthropic()

targets = client.beta.organization.claude_tag.bundles.targets.list(
    "capp_011CZkZjLP1cWxj5EtMmdgbq"
)
```

Next comes the matching. A target's `slch_` ID maps to one channel. A target's `slws_` ID maps to a workspace and to that workspace's channels. The map won't include Bundles that Claude Tag manages, which the API leaves out, so the team also checks claude.ai.